`3 of 13 tools available` is the kind of MCP (Model Context Protocol) tool count that a Claude Code cloud session can show for a server. It means that Claude can use 3 of the server's tools and can't use the other 10. Three causes are worth checking, though others exist: a deny rule that names the tool or its whole server, a full tool name longer than 128 characters, and a tool that the server lists for its own interface and not for Claude.